**My bookkeeper says it's risky to forecast as if every PayPal payment lands within a day or two. Is she right?**

She is, by the account of the cash-flow-snapshot skill in Anthropic's Small Business plugin. Its gotchas file treats the assumption that all PayPal receipts settle in 1–2 business days as a mistake. The reason it gives is that PayPal holds funds differently for disputes, for new sellers and for high-value transactions. Applying one flat settlement figure to all receipts therefore produces what the file calls "overconfident inflow timing." The skill has Claude measure the lag from the actual PayPal transaction history instead.